**Q: My parser groups Claude for Government Compliance API events by `organization_id`, and it choked on some events where that field was `null`. Is that a bug? I'm using a key from the tenant admin portal.**

It is expected behavior. A tenant-level key returns the events of every organization in the tenant, and it also returns tenant-level activity: changes to single sign-on, to the list of tenant administrators, and to tenant-wide settings.

Some of those events, such as a change to tenant-wide settings, belong to no single organization. For them, the Compliance API sets both organization fields to `null`:

```json
"organization_id": null,
"organization_uuid": null
```

Update the parser to accept `null` in both fields when it reads from a tenant-level key, for example by grouping those events separately.